**Prefix check test: earning trust in it**

A prefix check test confirms that your code leaves the content before each thinking block unchanged on Claude API models with preserved thinking, such as `claude-sonnet-5-6`. It deserves trust only once you have watched it fail. Run a session through your own code with prompts that make Claude think, alter something deliberately, and confirm the test catches it. Then take the alteration out and run sessions that compact, add tools late, change instructions, switch models, or resume. Ordinary turns aren't enough, because they never exercise the code behind those operations.